A program director at a regional nonprofit is reviewing her organization's Claude subscription. Her grant writers store their drafts in OneDrive, and she has heard that Claude can now put documents there with less waiting. Her question is whether her staff can get this, and on which kind of plan.

Anthropic's Claude changelog gives the answer: faster file saving to SharePoint and OneDrive is generally available for eligible organizations on Team and Enterprise plans. Two conditions apply together. The organization must be on a Claude Team or Enterprise plan, and it must be eligible.

For organizations that qualify, the Claude app can supply a file's contents when Claude saves to SharePoint or OneDrive. Because Claude doesn't have to write everything out, saves finish sooner. They still go through the connector's write tools.